The Messages API has preserved thinking for all nine supported models on five offerings: the Claude API, Claude Models on Google Cloud (Anthropic managed), Claude Models on Google Cloud (Google managed), Amazon Bedrock (bedrock-runtime), and Microsoft Foundry (hosted on Anthropic). Preserved thinking determines which thinking blocks from earlier turns Claude can use. The nine are Claude Fable 5.2 and 5.1, Claude Mythos 5.2 and 5.1, Claude Opus 5.6 and 5.5, Claude Sonnet 5.6 and 5.5, and Claude Haiku 5.5.